**The seven vertical presentation extensions in anthropics/commerce-agents**

`itinerary.py`, `occupancy.py`, `plan_matrix.py`, `plan_mix.py`, `venue_map.py`, `hold_view.py` and `event_pacing.py` are the seven vertical presentation extensions in the anthropics/commerce-agents repo. Each adds a UI component for one vertical beyond the built-in set. Their full paths are:

```text
examples/travel/api/itinerary.py
examples/travel/api/occupancy.py
examples/telecom/api/plan_matrix.py
examples/telecom/api/plan_mix.py
examples/entertainment/api/venue_map.py
examples/entertainment/api/hold_view.py
examples/entertainment/api/event_pacing.py
```